Volunteers edit a shared spreadsheet of approved shops, and a gift-idea bot loads it as the set of sites that Claude may search. The maintainer reviews new rows by eye and approves whatever looks familiar.

Looks are not enough. In a homograph attack, Unicode characters imitate ordinary letters: `аmazon.com` with a Cyrillic `а` appears identical to `amazon.com` yet is a different domain. Such names can bypass the domain filters on the Claude API's web tools, the `allowed_domains` and `blocked_domains` fields. An approved look-alike would let Claude reach a site that nobody meant to allow.

The defense is to use ASCII-only domain names in allow and block lists, and to audit the entries already there for non-ASCII characters. Plain Python can flag them:

```python
domains = ["example.com", "docs.python.org"]
suspects = [d for d in domains if not d.isascii()]
print(suspects)
```

Run the check on existing rows and on each new one.